Months of quiet operation can end in sudden 400s for a harness that has been editing Claude conversation history without anyone noticing. The preserved-thinking rejection might or might not arrive for a given request on models other than Claude Opus 5.6, Claude Sonnet 5.6, Claude Fable 5.2, Claude Mythos 5.2 and Claude Mythos 5.1 (on Bedrock and Vertex, the account's first-use date also matters). The uncertainty applies to requests where `prefix_mismatch_behavior` is unset. Either remove the history edits from the harness or give that field an explicit value.